**Q: I've used plenty of bioinformatics pipelines. Isn't Biomni just choosing from a library of prebuilt workflow templates?**

It isn't. Biomni, the Claude-based biomedical agent built by Stanford researchers, uses what Anthropic's case study calls dynamic workflow composition: it creates input-specific, biologically meaningful step-by-step plans on the fly, without predefined templates. The same architecture includes multi-modal data processing, which analyzes genomics, proteomics, imaging and clinical data simultaneously. Biomni also performs protocol generation, designing detailed experimental procedures that the case study describes as matching expert standards. A further capability, cross-domain synthesis, identifies connections between disparate research areas in order to generate novel hypotheses.